The "Add people" field at the top of a Claude artifact's Share menu, labeled "Invite people by email" on Pro, Max, and Ultra plans, sends email invitations (beta). Open the artifact, click "Share," and type the address there. Select the Invite option that shows the address, choose "Viewer," "Commenter," or "Editor" under "Their access," and click "Invite." On Team and Enterprise plans, an address belonging to someone in your own organization adds that person directly, with no invitation.